Which leads need a follow-up? How well is a given capture point converting? Is adoption on the rise, and is some part of the capture setup broken or wasted? An operator who collects field leads through QR codes, links and forms can put these questions to Claude in ordinary words by connecting Mojo — Pocket Capture, a connector offered in the Claude marketplace.